"If I switch this on, who else gets to read our scripts?" asks a developer at a video-production tool that drafts voice-over text with Claude. He wants an AWS-side record of requests for debugging, but he is unsure where that setting lives and what it changes.

The record comes from AWS CloudTrail, which can capture Claude Platform on AWS requests that pass through the AWS gateway. Claude Platform on AWS is the Anthropic-operated Claude API accessed through AWS. CloudTrail is configured within the customer's own AWS account, so that is where he sets it up. Enabling logging does not give AWS or Anthropic access to the customer's content beyond what is necessary for billing and service operation.

Since the drafting calls are inference operations, they count as Data events. Capturing them takes explicit data event logging configuration and brings additional CloudTrail charges.